Anthropic.Mcp is a package in the Anthropic C# SDK, whose code lives in the repository anthropics/anthropic-sdk-csharp. Its version 1.0.0 was released on 2026-10-21. A C# developer who sees Anthropic.Mcp 1.0.0 in a project's dependencies is looking at that October 21, 2026 release. The release date matches the name of the API version that the release added support for, which is also 2026-10-21.